# Briefing for a new compliance reviewer: what session transcripts contain

Claude Enterprise organizations can read their users' work in Claude apps and agents through the session endpoints of the Compliance API. No other kind of organization has access to these endpoints.

**The unit of review.** A session is one conversation with Claude. Its transcript is an ordered record: what the user asked, what the assistant answered, which tools were called, and what those tools returned. Transcripts serve two purposes, eDiscovery (electronic discovery) exports and data loss prevention (DLP) enforcement.

**The products in reach.** Expect transcripts from these products, and remember that coverage of some of them is in beta:

- Cowork
- Claude Code
- Claude Science
- Claude for Microsoft 365
- the Claude add-ins for Google Docs, Google Sheets, and Google Slides
- Claude in Chrome
- Claude Tag
- the new projects experience

**Two places to look.** Sessions are split between two endpoint families. The local family, at `/v1/compliance/apps/sessions/local`, holds sessions that run on users' machines. The remote family, at `/v1/compliance/apps/sessions/remote`, holds sessions that run in the cloud in Anthropic-managed environments. Both are read-only, so a reviewer cannot change anything through them. A field named `product_surface` in responses says which product a session belongs to, with values such as `claude_science` or `cowork_remote`.

**The credential.** Calls use a Compliance Access Key with the `read:compliance_user_data` scope. A team that already reads chats, files, and projects through the Compliance API holds exactly that key and scope. Such a team can begin retrieving transcripts without requesting another key or scope, changing a setting, or updating its client.